`anthropic-version: 2026-10-21` and `content-type: application/json` accompany the `Authorization: Bearer` header in Anthropic's example `curl` request to the Claude Messages API using `ant` CLI credentials. The bearer header holds the access token from `ant auth login`. No `x-api-key` header appears, since that one is only for API keys.

```bash
curl https://api.anthropic.com/v1/messages \
  -H "Authorization: Bearer $(ant auth print-credentials --access-token)" \
  -H "anthropic-version: 2026-10-21" \
  -H "content-type: application/json" \
  -d '{
    "model": "claude-opus-5-6",
    "max_tokens": 256,
    "messages": [{"role": "user", "content": "hi"}]
  }'
```